**Who answers the mod when nothing real is running**

During a Claude Code mod test, models, stores, and tools are all absent. A mod that waits for Claude Code to reply to a tool call, a model request, or a store read would otherwise get nothing back, so the test provides the reply. It does so through the second argument of the test function, `on`, while the first argument, `$`, fires the events. For example, `on('tool.call', () => ({ result: 'ok' }))` answers tool calls. A hook registered this way to stand in for Claude Code is called a stub.